**Which policy covers the information Claude in Chrome gets from Google APIs?**

The relevant one is the Chrome Web Store User Data Policy. Anthropic describes Claude in Chrome as a Google extension and states that its use of information received from Google APIs will adhere to that policy, specifically including the policy's Limited Use requirements. This is Anthropic's own stated commitment, and its scope is the information that the extension receives from Google APIs. Anyone checking how the extension is meant to treat that information should look to the Chrome Web Store User Data Policy and its Limited Use requirements.